**An export tool that should appear only after the analysis is done**

A reporting agent on the Claude Messages API has an `export_report` tool ready from the first request, but shouldn't offer it until the analysis finishes. Because the tool is already known, list it in `tools` and mark it `defer_loading: true`. When the time comes, append a system message that points to it, using the `inline-tools-2026-09-15` beta header:

```json
{
  "role": "system",
  "content": [
    {
      "type": "tool_addition",
      "tool": {"type": "tool_reference", "name": "export_report"}
    }
  ]
}
```

Had the tool been unknown at the start, or had its schema changed later, the block would instead carry the full definition as a `tool_definition`.